**Reading a 403: an Activity Feed key meets claude.ai content in the Claude Compliance API**

An integration that had been calling `GET /v1/compliance/activities` successfully was extended to pull Claude Code session transcripts. The new calls failed with a scope error in this format:

```json
{
  "error": {
    "type": "permission_error",
    "message": "Missing required scopes. Got: ['read:compliance_activities'] Needed one of: ['read:compliance_user_data', 'read:org_audit']"
  }
}
```

`Got` lists the scopes, or permissions, that the key carries. `Needed one of` lists the scopes that the endpoint accepts.

*Why the old calls worked.* The Activity Feed, which returns organization-wide activity events, is open to any key holding `read:compliance_activities`. User content has a higher bar. For claude.ai chats, files, projects, and session transcripts, use a Compliance Access Key (prefix `sk-ant-api01-`, created in claude.ai by a primary owner or organization owner) with `read:compliance_user_data`.

*What the fix unlocks.* That single scope lets the key list the sessions that users run in Claude apps and agents, Cowork and Claude Code among them, and download the transcript of each. It also retrieves chats, files, and projects.

*What the fix leaves out.* Removal is a separate permission. If the integration later needs to delete claude.ai chats, files, or projects, its Compliance Access Key must carry `delete:compliance_user_data`.

*One failure that no scope repairs.* In a Claude Enterprise organization, local session transcript content is captured only while the Compliance API is on. A correctly scoped key cannot fetch content from a period when the Compliance API was off, because that content was never captured.